**Preserved thinking and edits to earlier content in Claude requests**

Preserved thinking affects how a conversation can be changed on the Claude models that have it. On those models, a Messages API request that edits earlier content can get a 400 error when it sends thinking blocks back. The condition matters for prompt caching designs that update earlier segments, such as knowledge base documents in the system prompt, while a conversation is under way. During a conversation on a model with preserved thinking, send the change in a new message instead.